SEP-2148 (MCP Contributor Ladder, created 2026-01-15, status Final) defines contributor roles for the Model Context Protocol project and attaches minimum timelines to advancement. It treats those timelines as floors, not targets. A contributor who has met a minimum timeline becomes eligible to be considered for advancement, but reaching the minimum does not create any entitlement to the next role.